# Live translation in the Claude mobile apps

Live translation is a feature of Claude's phone apps for face-to-face conversation between two people who don't share a language. The pair uses a single phone. Claude renders each translation in two ways: as text on the screen and as speech said aloud.

**Availability.** The feature is in beta. It is offered on the Pro, Max, and Ultra plans, in Claude for Android and in Claude for iOS, where it runs on iPhone only. Time spent translating is not set apart from other use of Claude: live translation counts toward your regular usage limits.

**Languages.** Live translation draws on voice mode, another Claude feature, in two respects. The languages it supports are the same ones that voice mode supports. And the language it first assigns to you is whichever one you have set for voice mode. That assignment is only a starting point. A card showing both languages appears before the session begins, and tapping a language on it lets you choose a different one.

**How a session flows.** At the opening of a session, both participants see a brief notice, each in their own language, stating that Claude is an AI translating the conversation. From then on, the two people alternate speaking, with no button to press when the turn passes from one to the other.

**Limits of trust.** Claude can make mistakes when it translates. Live translation should therefore not be relied on for medical, legal, or emergency situations.